After two companies merge, a platform administrator replays stored Claude conversations from one company's account through the other's. He wants to learn whether the old thinking blocks still reach the model.

With the header `anthropic-beta: thinking-binding-controls-2026-08-01`, the beta Messages API (`POST /v1/messages`) lists each removed block as a `thinking_dropped` entry in the response's `input_transformations` array. Two `reason` values concern who the block was created under or for. `organization_binding_mismatch` means the block was created under a different organization, and the requesting organization is not one of its additional organizations. An organization here is an Anthropic organization, an AWS account or a Google Cloud project. `end_user_binding_mismatch` means the block was created for a different end user, or was removed by the consumer-organization binding. The administrator can count entries by `reason` and use each entry's `path` to find the affected block.